**Estimating cell type proportions in multi-cellular spots**

Many spatial transcriptomics platforms measure at multi-cellular resolution. Technologies such as Visium record gene expression at defined locations in space, but on many platforms a single location covers several cells. Deconvolution addresses this by estimating what share of a spot belongs to each cell type, with a single-cell dataset serving as the reference. The scvi-tools method for this task, as described in the scvi-tools skill of Anthropic's bio-research plugin, uses variational inference and is called DestVI.